**Decision guide: which Wflow plugin skill fits the task?**

The Wflow plugin for Claude bundles five skills for wflow.com document approval workflows: approval-paths, audit-trail, issued-invoices-import, missing-recurring-invoices and user-management. The questions below sort out when three of them apply. Each of these three works through the wflow MCP server.

*Is the task about approval templates?* Use approval-paths. Approval paths are wflow.com's approval templates, and this skill designs, reviews, exports, bulk-edits, creates and copies them. A team with no paths yet would look to branch (A) of the skill's four branches, a guided design from scratch whose end product is an Excel file of paths. Bulk editing and copying apply to paths that already exist.

*Is the task about people or roles?* Use user-management. It onboards users into wflow.com manually or by a template user, and it can do so across multiple organizations. The same skill creates a role, edits one or audits one, and it covers delegation.

*Are there outgoing invoices that were created in another system?* Use issued-invoices-import. It is built for issued invoices produced in a system other than wflow.com, such as an invoicing tool, an e-shop, an ERP or a hand-kept Excel sheet. Any xls, xlsx or csv file can serve as the input, and the skill imports its invoices into wflow.com.

Tasks involving audit-trail PDFs or missing received invoices belong to the two remaining skills, audit-trail and missing-recurring-invoices.